**Why a tunnel has room for two unarchived certificates**

Replacing a tunnel's CA certificate without a gap calls for the new certificate and the old one to be attached at the same time. That is the reason a tunnel accepts up to two certificates that have not been archived, and two is also the maximum. In the Anthropic Terraform provider (public beta), each of those CA certificates is declared as an `anthropic_beta_tunnel_certificate` resource.